Gideon volunteers as the programmer for a sailing club. He wants a record of what his Ruby program does each time Claude for Desktop calls it, but he has deleted all his print statements because they kept breaking things, and now he sees nothing.

His program is a Model Context Protocol (MCP) server running over STDIO (standard input and output). The recommended practice for a Ruby MCP server is a logging library that writes to stderr or to files. That keeps log text away from stdout, where it would corrupt the JSON-RPC messages. Ruby's `logger` library pointed at `$stderr` does the job:

```ruby
# Bad (STDIO)
puts "Processing request"

# Good (STDIO)
require "logger"
logger = Logger.new($stderr)
logger.info("Processing request")
```

With the second form, Gideon gets his messages back and the server keeps working.